**A background subagent that isn't running in the current Claude Code session**

When a background subagent isn't running in a Claude Code session, the conversation can report it by name, and Claude responds to that report without being asked. A user who still wants the subagent's work after reading Claude's response should request it from Claude. The report, which comes up in connection with agent view (research preview) and background sessions, says that the background agent `was carried into this session and not resumed`.